**New to this, so sorry if it's obvious: does the Zoom plugin's S2S OAuth with Redis example ask Zoom for a fresh token on every single request?**

It doesn't. The `tokenCheck` middleware in this Server-to-Server OAuth example, part of the partner-built Zoom plugin for Claude in Anthropic's knowledge-work-plugins repository, looks in Redis first:

```javascript
let token = await redis.get('access_token');
```

Redis returns null when the key doesn't exist. Only in that case does the middleware call `getToken()`, the function that requests a token from Zoom, and then store the new token with `setToken`, the function that writes it to Redis with an expiry. While the `access_token` key is present, requests reuse the cached value and no token request is made.